**Stop and SubagentStop**

Stop is a Claude Code hook event that fires when Claude wants to end its turn. A hook on this event, which is deterministic code run at that fixed point, can check a condition and refuse the stop if it isn't met. The hook refuses by exiting with code 2, the blocking exit code, which tells Claude it is not done yet. A matching event, SubagentStop, fires when a sub-agent finishes.